**Q: My Python request to Claude with a sentiment tool went through. Where's the JSON in the response?**

It's in the `input` of the `tool_use` content block. The Claude Cookbook recipe on extracting structured JSON with tool use (April 3, 2024) reads it with the Anthropic Python SDK this way:

```python
json_sentiment = None
for content in response.content:
    if content.type == "tool_use" and content.name == "print_sentiment_scores":
        json_sentiment = content.input
        break
if json_sentiment:
    print(json.dumps(json_sentiment, indent=2))
else:
    print("No sentiment analysis found in the response.")
```

Here `response` is what `client.messages.create` returned, and `json` is Python's standard module. Replace the tool name with whichever one you defined. Because the variable starts at `None`, the fallback message prints when no matching tool call turns up.